Where you serve Claude decides which instructions to follow when offering customers Enterprise Frontier Safeguards (EFS), in beta for customer traffic. Claude Platform on AWS and the Anthropic managed form of Claude Models on Google Cloud share the steps titled "Setup on other platforms." The Google managed form uses the Google Cloud setup steps for platforms, and Amazon Bedrock uses "Offer Enterprise Frontier Safeguards on Amazon Bedrock." Claude Platform uses the main setup steps. Anywhere else that you can offer EFS, reach out to the account team at your cloud provider.